Bash and dedicated tools sit at opposite ends of a breadth-versus-control tradeoff in a Claude API agent. A bash tool can perform almost any action, but the harness (the developer's code that handles tool calls) receives only an opaque command string, identical in shape whatever the action is. A dedicated tool covers a single action and supplies the harness with an action-specific hook and typed arguments.